A freelancer maintaining a plain HTML site for a yoga studio has no build step, so he adds Zoom's video library with a script tag. He pastes in sample code that begins with `ZoomVideo.createClient()`, and the name is not there.

The cause is a naming difference in the Zoom Video SDK for Web. With npm, code imports the library as `ZoomVideo`. The CDN script instead exports as `WebVideoSDK`, not `ZoomVideo`. The Zoom plugin's video-sdk/web skill shows the fix, which takes the `default` property and assigns it to the familiar name:

```html
<script src="js/zoom-video-sdk.min.js"></script>
```

```javascript
// CDN exports as WebVideoSDK, NOT ZoomVideo
const ZoomVideo = WebVideoSDK.default;
```

With that line in place after the script loads, his code has a `ZoomVideo` object to call.